**A user saw a paragraph of Claude's reply and then got our Inference hooks deny error. I thought a deny meant they'd see nothing. Bug?**

That's expected when the deny answers a tool call frame, the request that your AI security server receives about tool calls rather than about the prompt. Text delivered before the first tool call is not taken back. The deny stops all of the tool calls and ends the response with the same error as a denied prompt, your `deny_reason` included. An `allow` would have let the tool calls run and the response continue.

Tool call frames in Inference hooks (Claude Enterprise organizations only) take the same verdict body as prompts, and every verdict rule applies unchanged, including HTTP 200 with `action` set to `"allow"` or `"deny"`.